The two SDK credentials used to create the JWT are what the Zoom plugin's Video SDK session-join example for Linux says to inspect when authentication does not succeed. In its Python generator the SDK key goes into the payload as `app_key`, and the SDK secret signs the token:

```python
token = jwt.encode(payload, sdk_secret, algorithm="HS256")
```

According to the example, which is part of the partner-built Zoom plugin in Anthropic's knowledge-work-plugins repository, checking `SDK_KEY` and `SDK_SECRET` is the solution to the error "Auth failed".